**Q: Before I start Claude Academy's MCP tools lesson: does the example document server need a database, and what can it actually do?**

No database is involved. The example server, named DocumentMCP, keeps all of its documents in memory as a simple Python dictionary called `docs`. The keys are document IDs and the values are the document content.

It exposes two tools. The `read_doc_contents` tool reads a document by ID, and the `edit_document` tool updates a document with a find-and-replace. The server is written for version 1 of the MCP Python SDK and is created like this:

```python
from mcp.server.fastmcp import FastMCP

mcp = FastMCP("DocumentMCP", log_level="ERROR")
```

If you set up your own project, install `"mcp[cli]<2"`, because that import fails on version 2.